**Q: If I hit `←` in Claude Code while subagents are still busy, do they get restarted? I remember a ten-second cutoff.**

The ten-second restart belongs to versions before v2.1.203. Pressing `←` backgrounds the current session so that it appears as a row in agent view, the screen for background sessions that also opens with `claude agents`. In Claude Code v2.1.203, pressing `←` while subagents are running began waiting for them instead of restarting them after ten seconds.

On v2.1.203 or later, then, expect backgrounding to wait on the running subagents. Agent view is in research preview, and its keyboard shortcuts may change.